Lena's deployment job at an engineering firm uploads a Plugin version and tries to serve it seconds later. The second step keeps failing with HTTP 409, though running it by hand a little later works. Her Claude Enterprise organization has content scanning enabled.

The timing is the cause. With content scanning on, the Update Plugin endpoint of the Plugins API, `POST /v1/organizations/plugins/{plugin_id}`, refuses a version whose `content_scan.status` is still `processing`. It answers with a 409 and the `error_code` `scan_pending`, and the fix is to retry once the scan finishes.

Her job should handle a second temporary failure as well. If the scan outcome cannot be read at that moment, the request fails with a 503 instead, and that response is retryable too.